# How to publish skills from an MCP server

These steps apply to a server that implements the MCP Skills extension (`io.modelcontextprotocol/skills`). SDK and host support for the extension is still being implemented.

**1. Serve valid skills and every method you declare.** Each skill must be a valid Agent Skill: a directory with a `SKILL.md` file and optional supporting files. The server must implement its declared methods, and that includes base Resources support, since skill files are delivered through `resources/read`. The declaration in `server/discover` (protocol revision `2026-07-28` or later) looks like this:

```json
{
  "capabilities": {
    "resources": {},
    "extensions": {
      "io.modelcontextprotocol/skills": {
        "directoryRead": true
      }
    }
  }
}
```

Setting `directoryRead: true` commits the server to supporting every directory in the skill namespaces it serves.

**2. Build accurate entries.** A skill entry is what `skills/list` and `skills/get` return for a skill. Preserve all frontmatter fields, and publish a complete manifest (the listing of the skill's files) computed from the bytes you actually serve. The exception is a skill whose resources are declared `"dynamic"`.

**3. Answer direct lookups.** A client must be able to fetch a skill with `skills/get` whether or not it was listed. When a listing is paginated, keep each entry whole, because entries are atomic and one manifest must never span two pages.

**4. Watch the size.** A server should not exceed 512 files or 16 MiB for one skill, and `SKILL.md` counts toward those totals. Hosts are required to support skills up to those limits. Support for anything larger is optional, so an oversized skill may work on one host and not on another.